**Worked example: rebuilding a Message by hand from Claude Messages API events**

Suppose a streamed Messages API response holds, among its content blocks, a web search result and some text. This walkthrough follows the server-sent events (SSE) and tracks what a client knows at each step.

1. `message_start` arrives first. It supplies a `Message` object whose `content` is empty, which the client keeps as the shell to fill.
2. The `web_search_tool_result` block opens with `content_block_start` and closes with `content_block_stop`, with no delta between them. Server tool results like this one are delivered whole. So are `redacted_thinking` blocks, unless the request asks for token estimates, and so is the `fallback` block that marks each model boundary of a server-side fallback.
3. The text block opens, receives any number of `content_block_delta` events, and closes. A text delta looks like this:

```sse
event: content_block_delta
data: {"type": "content_block_delta","index": 0,"delta": {"type": "text_delta", "text": "ello frien"}}
```

   The name on the `event:` line reappears as `type` in the JSON data, which holds for every event. The `index` is the block's position in the final `content` array, so a delta with index 0 updates `content[0]`.
4. One or more `message_delta` events report top-level changes to the final `Message`. Imagine that two arrive, and the same token count in `usage` reads 40 in the first and 95 in the second. The figure to record is 95, not 135, because these counts are cumulative.
5. `message_stop` ends the stream.